**Q: I'm new to the MCP community and would like to start a group for discussing a problem area, not for building anything yet. How do I kick that off?**

What you describe is an interest group, the Model Context Protocol (MCP) project's kind of group for identifying and discussing a problem. Go to the MCP Discord at discord.gg/modelcontextprotocol, open the `#wg-ig-group-creation` channel, and fill out the creation template there. A Core Maintainer then reviews your proposal. The template alone does not establish the group: the interest group and its Facilitators, the people who lead it, need the same sponsorship that a working group and its Leads need. After sponsorship, the Facilitators organize the group and submit a charter.